An IT engineer at a logistics firm is building a dashboard that shows staff when their Claude allowance refreshes. Her first draft counts 30 days from each person's hire date, and the numbers never line up.

Her company is on Claude Enterprise, and the Spend Limits API (available to Claude Enterprise organizations only) settles the question with its `period` field. This is the recurring window over which a spend limit is enforced and spend resets. The one supported value is `monthly`, and monthly spend resets at 00:00 UTC on the first of each calendar month, so her countdown should point at that moment.

A spend limit is identified by its `(scope, period)` pair, so she keys her local records on both values. She also treats `period` as an open set, letting her parser accept values other than `monthly` without crashing.